# Troubleshooting late results with Claude API async tools

These entries apply to custom tool loops on the Claude API with a model that supports async tools. An async call is one whose first `tool_result` had `"status": "running"`. A late result is a later `tool_result` with the same `tool_use_id`.

**A request returns a 400 error after you drop a tool from `tools`.** Check whether the tool had an async call earlier in the conversation. Its definition has to be present in each later request, including after the call has ended. Put the definition back. If the aim was to keep Claude from calling the tool again, use mid-conversation tool changes.

**You trim history and aren't sure which blocks can go.** As long as a call is running, the call and every one of its results stay in `messages`. Once it has ended, the requirement shrinks: the call and its first result stay whenever any later result of that call is still in `messages`.

**Claude calls `wait` after the result was delivered and doesn't report it.** Look at the assistant response just before the late result. When Claude ends its turn during a running call, that response can be empty, meaning that `content` holds no blocks. The API accepts such a response in the history, so no error points to it. A loop that stores every response should test for empty `content` and omit that response from `messages`.

**The same job started twice.** On rare occasions Claude calls the tool a second time and leaves the late result unused. Where a second run costs money or changes something, make the tool safe to repeat. For instance, have it return the job that is already in progress, or the result it stored, without starting the work over.